Anthropic's guide "The AI investment firm" closes its chapter on middle-office risk management with a stated outcome of using agents in that function. According to the guide, risk managers review drafted commentary before they sign off. They can also trace each explanation to the data as it stood that morning.